**Runbook: the Claude request succeeded, and the output folder is empty (Go)**

Use these steps when a Go job built on the Anthropic SDK asks Claude to generate files with code execution, or with an Agent Skill such as `pptx`, and nothing appears locally.

**Step 1. See what ran.** In the `block.AsAny().(type)` switch over `response.Content`, log each server tool call by name and raw input:

```go
case anthropic.ServerToolUseBlock:
    fmt.Println("tool:", b.Name, "input:", b.JSON.Input.Raw())
```

**Step 2. Confirm that ids are gathered.** The result blocks identify generated files by `FileID`. Declare `var fileIDs []string` and append each `output.FileID` while reading the response. A presentation made by a skill is found the same way, in the code execution result blocks.

**Step 3. Check the download call.** `client.Files.Download` has three parameters: a context, the id string and an `anthropic.FileDownloadParams{}` value that may stay empty. It returns an `*http.Response` and an error, so the bytes come from `Body`.

**Step 4. Write and close.** Compare the job's loop with this one, which names each local file after its id:

```go
for _, id := range fileIDs {
    file, err := client.Files.Download(ctx, id, anthropic.FileDownloadParams{})
    if err != nil {
        log.Fatal(err)
    }
    out, err := os.Create(id)
    if err != nil {
        log.Fatal(err)
    }
    if _, err := io.Copy(out, file.Body); err != nil {
        log.Fatal(err)
    }
    file.Body.Close()
    if err := out.Close(); err != nil {
        log.Fatal(err)
    }
}
```

Both `file.Body` and `out` are closed on every successful pass, and the error from closing `out` is checked.